**A crash that wiped one task's cost to zero**

Jamal, a graduate student, runs separate agent tasks one after another from Python and saves whichever cost arrived last. One task crashed and was logged as free, although it had done work first.

With the Python Claude Agent SDK, each result of a `query()` call carries that call's running total, and a crash may produce a zeroed result. Jamal should keep the last nonzero value per call and add it after the try/except:

```python
from claude_agent_sdk import query, ResultMessage
import asyncio


async def main():
    total_spend = 0.0
    prompts = [
        "Read the files in src/ and summarize the architecture",
        "List all exported functions in src/auth.ts",
    ]
    for prompt in prompts:
        call_cost = 0.0
        try:
            async for message in query(prompt=prompt):
                if isinstance(message, ResultMessage) and message.total_cost_usd:
                    call_cost = message.total_cost_usd
        except Exception as error:
            print(f"Call failed: {error}")
        total_spend += call_cost
    print(f"Total spend: ${total_spend:.4f}")


asyncio.run(main())
```

The truthiness check skips both zero and `None`, since the field is optional in Python. The pattern applies to independent calls without `resume` or `continue`, and the total is a client-side estimate.